A medical writer has been assigned a complete study document for a phase 2 drug trial. A colleague began the work in the same folder last week, and the writer does not know how far it got.

He can pick Full Protocol Mode, option 2 in the clinical-trial-protocol skill from Anthropic's `anthropics/healthcare` repository. In this mode the skill tells Claude to run Steps 0-5 sequentially until complete: initializing the intervention, researching similar protocols, writing the foundation, intervention and operations sections, and generating the final file. Claude first checks for existing waypoints, the saved progress files in `waypoints/`. If they exist, it resumes from the last completed step. If there are none, it starts from Step 0. The writer does not have to work out the stopping point himself.